A lab technician streams sixty sample descriptions to Claude each night. Some mornings only twenty are answered, yet the script finished without raising anything.

His script uses the Python Agent SDK and passes an async generator to the `query()` function. When that generator raises an exception, the `async for` loop over `query()` ends with no exception. The SDK logs this line at `ERROR` level, and Python prints it to stderr if logging isn't configured:

```text
Prompt stream failed; closing stdin: <your exception's message>
```

To get the traceback, he wraps the generator's body in `try`/`except`, logs the exception with its traceback and raises it again:

```python
import logging

async def messages():
    try:
        async for message in load_samples():  # his own generator
            yield message
    except Exception:
        logging.exception("Prompt generator failed")
        raise
```

Then he fixes the exception that was logged.